**Q: I was about to write a little wrapper that strips `model` out of my SDK calls and injects a version field for Google Cloud. Good idea?**

Skip the wrapper. Claude Models on Google Cloud (Google managed) does differ from the Messages API in two main ways: the endpoint URL names the model, and `anthropic_version` travels in the body. Those are edits you make by hand only in cURL requests. The Anthropic SDK takes care of both.

Keep passing `model` as usual, and the SDK relocates that value into the Agent Platform URL. It also fills in `anthropic_version`, using the same API version it uses with the Claude API. In Python, with an `AnthropicVertex` client:

```python
message = client.messages.create(
    model="claude-sonnet-5-6",
    max_tokens=1024,
    messages=[{"role": "user", "content": "Hey Claude!"}],
)
```